Each record that ties one organization member to one Claude Academy course has its own object type in the Claude API. A member and a course together define what such a record describes, and it shows how far that member has progressed in that course. In the organization Academy endpoints, the object that holds this per-member, per-course record is called `AcademyEnrollment`.